`auth.static_bearer.mcp_server_url` is an argument of the `anthropic_beta_vault_credential` resource in the Anthropic Terraform provider. It is a String, marked sensitive, that holds the URL of the MCP server the credential authenticates against. The value cannot be updated in place. Any change to it replaces the resource, which means the credential is destroyed and then re-created.

```terraform
static_bearer = {
  mcp_server_url = "https://example-server.modelcontextprotocol.io/sse"
}
```